**Q: Our managed settings force developers to log in through a gateway. At what point does Claude Code turn analytics off, before or after login?**

It depends on the version. Claude Code 2.1.247 (August 26, 2026) changed analytics to stay off from startup, not only after login, in two situations: when managed settings force gateway login, and when a custom OAuth deployment is configured.

The gateway case changed again in 2.1.251 (August 28, 2026). From that release, analytics no longer turned off before sign-in solely because managed settings force gateway login or cannot be read. They stayed off once the user was signed in to the gateway, or when `DISABLE_TELEMETRY` was set. Run `claude --version` to see which release a machine has.